# Decision guide: Willow, WithWings, Wiz, Zenity or Zscaler for monitoring Claude

Willow, WithWings, Wiz, Zenity and Zscaler are five of the many platforms with integrations built on the Claude Compliance API. Such an integration lets a team monitor Claude activity inside a security tool that it already uses. The API is available to Claude Enterprise plans and Claude Platform customers. Match the team's main goal to the list below.

- **See and control what agents do across the organization.** Willow brings its AI agent governance to Claude usage through the Compliance API.
- **Notice when an agent strays from its job.** WithWings, which works across a Claude Enterprise environment, judges each agent's actions against its original purpose and detects drift, meaning a divergence between intent and behavior.
- **Find AI projects, models and users, together with their risks.** The Wiz connector discovers all three and identifies security risks such as elevated roles or sensitive data inside knowledge bases.
- **Get an automatic inventory.** Zenity discovers and lists all Claude agents, MCP servers, connected resources and non-human identities (those belonging to software, not people). It maps their relationships and security posture from the moment a session starts.
- **Inspect and control prompts.** Zscaler offers deep visibility into, and granular control over, every Claude prompt that an enterprise user creates.

Check which Claude product the organization uses before choosing. For Claude Enterprise, the Compliance API exposes conversation content, session content and activity feed events. For Claude Platform it exposes activity feed events only, such as API key creation or file downloads, and prompts and model responses are not available through it.